**Design note: a .NET service that calls Claude and retrieves files**

This service uses the Anthropic C# SDK to send messages to the Claude API and to fetch stored files. The decisions are recorded below.

**Messages.** Most call sites use the typed methods. Where a call site also needs HTTP details of a non-streaming request, it makes the call through `WithRawResponse` and then recovers the typed object with `Deserialize()`. Here `messageParams` is a `MessageCreateParams`:

```csharp
var raw = await client.WithRawResponse.Messages.Create(messageParams);
var headers = raw.Headers;
Message deserialized = await raw.Deserialize();
```

**Files.** Downloads arrive as a binary `HttpResponse`, so no deserialization applies. The service reads the content with `ReadAsStream()` and writes it out with `CopyToAsync`, which accepts a file stream or any other `Stream`:

```csharp
FileDownloadParams parameters = new() { FileID = "file_id" };
var path = "/home/user/documents/report.pdf";

using var response = await client.Files.Download(parameters);
using var contentStream = await response.ReadAsStream();
using var fileStream = File.Open(path, FileMode.Create);
await contentStream.CopyToAsync(fileStream);
```

**Tracing.** The application adds `AddSource("com.anthropic.sdk.csharp*")` to its OpenTelemetry tracer provider. Once those sources are registered, every request the SDK sends produces a span.

**Logging.** Because the SDK lacks a logging option, request logs come from a middleware written with `Handler.Create()` and placed in `Handlers` during client creation.

**API coverage.** The SDK's types target the documented API, and the service stays within them today. Should a part of the API that is undocumented or not yet supported become necessary, the C# SDK supports working with such parts too.